**Q: Where does Claude Code keep agent team data, and does it all disappear when I quit?**

Only part of it does. Agent teams, an experimental feature, store their data locally under a name built from the session: `session-` followed by the first eight characters of the session ID. That name fills in `{team-name}` in two locations.

The team config lives at `~/.claude/teams/{team-name}/config.json`. Claude Code removes the team config directory when the session of the lead, the main session running the team, exits normally.

The task list lives at `~/.claude/tasks/{team-name}/`, and this directory remains on disk after the session ends. To change how long Claude Code keeps it, set `cleanupPeriodDays`.